The `source` object of a Claude API image content block comes in two shapes with different fields. A base64 source has three: `type` set to `"base64"`, `media_type` with a value such as `"image/png"`, and `data` holding the base64 string. A URL source has two: `type` set to `"url"`, and `url` holding the address. In the TypeScript SDK they look like this, with `imageData` as the encoded file:

```typescript
source: { type: "base64", media_type: "image/png", data: imageData }

source: { type: "url", url: "https://example.com/image.png" }
```